An administrator who wants Claude Code sessions in a self-hosted environment to lose access to a particular host has two jobs. One concerns the runners: keep them subject to the runner egress rule. The other concerns the proxy that forwards session traffic: block the host there. That proxy is the self-hosted Agent Proxy. Remember that sessions can reach certain hosts with no bundle allowing them, including the Anthropic hosts that the Agent Proxy allows by default.